Context editing is a beta feature of the Claude API that removes chosen content from a conversation's history as that history grows. Clearing this content lowers costs and helps a conversation stay inside context limits. The feature also gives a developer fine-grained runtime control over what Claude receives. That control matters because context is a finite resource with diminishing returns, and irrelevant material left in the prompt degrades the model's focus.